A harassment-free experience for everyone, and a community that is open, welcoming, diverse, inclusive and healthy, are the two goals that members, contributors and leaders pledge to pursue around Claude Code Action. The first holds whatever a person's race, religion, nationality, ethnicity, age, body size, personal appearance, education, level of experience, socio-economic status, visible or invisible disability, sex characteristics, gender identity and expression, or sexual identity and orientation. These commitments make up "Our Pledge" in the Code of Conduct of Anthropic's anthropics/claude-code-action repository on GitHub.